**Changing how every employee works**

Engaging customers and delivering new products are the two ends of the range one executive used to describe how AI changed work at his company. He credited Claude Sonnet and Claude Code, saying they "have really changed the way every employee works." The statement came from Workato CTO Adam Seligman, and Anthropic features it in the case study about Workato's use of the Claude Platform.